A restaurant chain plans to dismiss a cook who came back from parental leave last month and recently reported a kitchen safety problem. The HR generalist asks which of those events matter.

Both appear among the default high-risk flags in the termination-review skill of the employment-legal plugin (Anthropic's anthropics/claude-for-legal repository). According to the skill:

- Being on, or recently back from, protected leave (FMLA or state equivalents, disability, parental, military) signals leave-law interference or retaliation.
- Raising concerns about illegality, safety or fraud implicates federal and state whistleblower statutes.
- A recent complaint to HR, an ethics hotline or a regulator signals a retaliation claim.
- A protected class that was recently disclosed or made visible, such as a pregnancy announcement, religious accommodation request or disability disclosure, signals a discrimination claim.

Any flag that fires must be escalated before the termination goes ahead.